A garden-layout designer takes a hand-drawn yard sketch, asks Claude for a planting plan, and screenshots the rendered result of each run. Its developer put sketches and screenshots into one list, and reviewers could no longer tell what went in from what came out.

The hillclimb state schema (v2) for `state.json` uses two different fields. `Example.attachments` is an `Attachment[]` of input artifacts for the test case, and the report shows them above the first user turn in the transcript view. `RepResult.attachment`, singular, is a plain string: the relative path to the output screenshot of one repeated run.

```json
{
  "id": "yard-03",
  "prompt": "Plan a low-water garden for this yard.",
  "attachments": [{ "ref": "inputs/yard-03.png" }],
  "results": {
    "v1": [{ "scores": { "fit": 7 }, "attachment": "shots/yard-03-0.png" }]
  }
}
```

The singular field takes a path string, not an `Attachment` object.